**Somebody changed who can see one of our groups, and I'd love a before-and-after. Does the Compliance API keep both versions, or only the new settings?**

It can carry both. When the visibility policy of an RBAC (role-based access control) group is updated, `GET /v1/compliance/activities` returns a `group_visibility_updated` activity. Its `group_id` is the tagged ID of the group whose policy changed. The `policies` array describes the visibility policy as it stands after the update, while `previous_policies` describes the policy before it, so comparing the two shows what changed. Both arrays are optional, so write your parsing code to cope with either one being missing from an activity.